**Fewer approval prompts, with a check on risky actions**

Ravi, a data engineer, gives Claude a long cleanup job and walks off to make coffee. When he returns, Claude has been waiting on an approval since the first minute. He wants work to continue without him, but he does not want every action to go through unchecked.

The Auto permission mode in Claude Code Desktop, the Code tab of the Claude desktop app, fits this. A permission mode sets how much Claude can do without asking for approval. In Auto, a classifier reviews actions in the background and blocks the risky ones instead of asking him. Claude applies its file changes, and an indicator such as `+12 -1` appears so he can review them afterward in the diff view. The mode is shown in the row under the prompt box. The Code tab requires a Pro, Max, Ultra, Team, or Enterprise subscription.